An appliance maker's chat assistant sends the same dishwasher manual excerpt with many customer questions. The developer wants to apply cache settings to that excerpt, and he assumes he would have to give up the citable format and resend the manual as plain text to do so.

He can keep the format. A `search_result` block in the Claude API, which holds your text with a source and title so Claude can cite it, takes an optional `cache_control` object for cache control settings. An example value is `{"type": "ephemeral"}`. The field sits at the top level of the block, alongside the other optional field, `citations`:

```json
{
  "type": "search_result",
  "source": "kb://dishwasher-manual",
  "title": "Dishwasher Manual",
  "content": [{"type": "text", "text": "Clean the filter monthly."}],
  "citations": {"enabled": true},
  "cache_control": {"type": "ephemeral"}
}
```

Neither optional field replaces the four required ones: `type`, `source`, `title` and `content`.